An incoming clinic student taking over a case needs to learn what to know or do first, which deadlines are pending, and which issues or decisions remain open. The student also gets the facts, practice area and current posture, the history of communications, pointers to documents drafted or filed so far, any flags from the professor, and the outgoing student's name, along with that student's relationship with the client where relevant. Claude for Law School Clinics, the legal-clinic plugin in Anthropic's claude-for-legal repository, collects all of this in one document per active case, the handoff memo.